Comparing the weather in San Francisco with the weather in Paris may lead Claude to ask for both lookups in one Claude API response. The application runs the first and the second before moving on, then places the two results side by side in one `user` message. It does not continue after finishing only one of them. This is the handling required for multiple tool calls, where a single response requests several tools.